**Q: I'm writing a housekeeping job for our memory stores. Can I find stores by creation date, and can archived ones be included in the results?**

Both are covered by filters on `list`. For memory stores in Claude Managed Agents (public beta, header `agent-memory-2026-07-22`), `list` accepts `created_at_gte` and `created_at_lte` to bound the creation date, and `include_archived` for archived stores.

Once the job has found its stores, the other operations available are `retrieve`, `update`, `delete` and `archive`. In the Python SDK these calls live under `client.beta.memory_stores`. Take care before automating `archive`: there is no unarchive, and an archived store can't be updated or attached to new sessions.